**Briefing: TLS termination in Anthropic Sandbox Runtime (srt)**

**Purpose.** The experimental `network.tlsTerminate` setting makes srt's proxy terminate HTTPS CONNECT tunnels in-process. That lets srt see the decrypted requests and filter them through `network.filterRequest`.

**Runtime.** The feature needs Node, or Bun 1.4 or later. On an older Bun, `SandboxManager.initialize` throws.

**Trust.** The sandboxed process is pointed at a trust bundle holding the MITM (man-in-the-middle) CA and the host's regular roots, so certificates minted by the proxy and real upstream certificates both verify. The CA comes from `caCertPath`/`caKeyPath`, or is ephemeral if those are omitted.

**Limits.** Two integer settings bound the terminated tunnels.

| Setting | Range | Default |
|---|---|---|
| `network.tlsTerminate.maxTunnels` | 1 to 65536 | 256 |
| `network.tlsTerminate.handshakeTimeoutMs` | 100 to 600000 | 10000 |

`maxTunnels` caps how many CONNECT tunnels are terminated at once. Past the cap, a CONNECT is answered `503` with `X-Proxy-Error: too-many-tunnels`, and the refusal is recorded as a violation once per command until half the slots are free again. A tunnel keeps its slot from CONNECT until it closes, so idle keep-alive tunnels count. Because the slot is taken before the client's first bytes are seen, a non-TLS CONNECT such as SSH to a host that would be terminated is also refused at the cap. Hosts in `excludeDomains`, which are not terminated, do not count.

`handshakeTimeoutMs` is the time a tunnel has, measured from its CONNECT, to finish the TLS handshake. Missing the deadline closes the tunnel and frees its slot, and a client that sends nothing is closed at the deadline as well. A tunnel past its handshake is never timed out by this setting.

**Live changes.** Both values are read at each CONNECT, so `updateConfig` changes them for the tunnels that follow.